**I figured only my own API edits get version history. If the agent rewrites a memory mid-session in Claude Managed Agents, is there any record?**

There is. Writes the agent makes under a memory store mount (`/mnt/memory/<store-name>/`) are persisted back to the store and produce memory versions, just as host-side `memories.update` calls from your code do. A memory version (`memver_...`) is an immutable snapshot of one mutation, with an `operation` of `created`, `modified` or `deleted`, so agent edits land in the same audit trail as yours.

On `self_hosted` environments the directory is a synced local copy, and other sessions see a write only after sync. Memory stores are in public beta. Never let credentials be written there, because memories are returned verbatim into later sessions.